HTTP 410 from Claude Platform's Usage and Cost Analytics API (beta) signals an expired paging cursor. The cursor, the `next_page` value passed back as `page`, expires when the underlying data refreshes. This status can reach you in a curl response or through an SDK iterator that is fetching pages automatically. The remedy is the same for both: start again from the first page.